"I think D4 is probably weighted a little heavy; bring it down a bit" is the kind of everyday instruction used to tune the weights in a 4,000-account scoring project at Anthropic. That adjustment came after naming the dimensions for Claude, running a test territory and checking the output, and before moving to the next territory. Sales leader Travis Bryant offers this loop to show that he needed no technical prompts to score accounts with Claude Cowork.